**Our whole workspace began failing well after a key change. Related?**

*A colleague revoked an encryption key around lunch. Nothing broke, so we moved on. Nearly an hour later, every Claude API call to one workspace started failing.*

The timing fits. On Claude Platform, once a customer-managed key (an encryption key your organization controls) has taken effect on a workspace, revoking or disabling it has a delayed effect. Requests may keep succeeding for up to an hour, and past that point, requests to that workspace fail. The quiet stretch you saw didn't show that the change was harmless. Check whether the revoked key is the one attached to the failing workspace. If so, expect failures to continue until you complete the recovery steps for a key that stops working.